**pip command for Claude on Bedrock?**

*Python, `bedrock-runtime` endpoint. What do I install, and why do I keep seeing an upper version bound?*

Install the Anthropic Python SDK with its `bedrock` extra, capped below version 2:

```bash
pip install -U "anthropic[bedrock]<2"
```

The `<2` bound holds the SDK on the last major version before API version `2026-10-21`. The latest SDK sends that API version by default, even through Amazon Bedrock. Claude models numbered 4.6 or lower on `bedrock-runtime` don't support it on Bedrock, and requests to them that send it can fail with a 400 error. Keep a pin in the place where your project installs the package, so that a later install doesn't upgrade it.